**List Message Batches on Google Cloud (Anthropic managed)**

On Google Cloud (Anthropic managed), List Message Batches is called at the host `claude.googleapis.com`. The URL contains the Google Cloud project, the location `global` and the workspace ID, followed by `/invoke/v1/messages/batches`. Authentication uses a Bearer token produced by `gcloud auth application-default print-access-token`, and the `anthropic-version` header is set to `2026-10-21`.

```bash
curl https://claude.googleapis.com/v1/projects/$ANTHROPIC_GOOGLE_CLOUD_PROJECT/locations/global/workspaces/$ANTHROPIC_GOOGLE_CLOUD_WORKSPACE_ID/invoke/v1/messages/batches \
    -H 'anthropic-version: 2026-10-21' \
    -H "Authorization: Bearer $(gcloud auth application-default print-access-token)"
```